**`environment_variable` credentials and substitution at egress**

An `environment_variable` credential is how an API key reaches a Claude Managed Agents job. The real key is substituted at egress, the point where a request leaves the sandbox. Inside the sandbox, which is the place where the agent's tools execute, only a placeholder is visible. Like other Claude Managed Agents credentials it is write-only, so it can be stored but not read back afterward.